**Knowing whether a code generation prompt produces good outputs**

Suppose a prompt asks a model to write code. A good response would contain nothing but Python, JSON or regex, with no explanation attached. Its code would be syntactically valid, and it would address the user's task directly and accurately. The Claude with Amazon Bedrock course on Claude Academy names these three example evaluation criteria Format, Valid Syntax and Task Following. Settling on such criteria comes first, ahead of building any grader to score the outputs.